**What does Anthropic say Claude brings to AI agents?**

On its AI agents solutions page at claude.com, Anthropic presents Claude as a model for building AI agents "that plan, act, and collaborate more effectively." The pitch rests on those three abilities: planning a task, taking action on it, and collaborating along the way. Anthropic adds that builders get "superior reasoning and human-quality responses" from Claude. The page's headline frames the whole offer as a way to "Make AI agents your unfair advantage." These are Anthropic's own descriptions of its product, written for people deciding what to build their agents on.